While reviewing a teammate's Terraform change, Tomás wonders whether the block that lists their Claude Managed Agents deployments must spell out a beta header value itself, and where extra beta values would go if the team needed them.

The `anthropic_beta_deployments` data source in the Anthropic Terraform provider always sends `managed-agents-2026-04-01` in the `anthropic-beta` header, so nobody needs to add that value by hand. Its optional `betas` argument, a List of String, supplies further values. They are sent in addition to `managed-agents-2026-04-01` and in addition to whatever the provider's own `betas` setting holds.

```hcl
data "anthropic_beta_deployments" "all" {
  betas = var.extra_betas
}
```

If the team has no extra values, Tomás can approve a block without `betas`; the header still carries `managed-agents-2026-04-01` and the provider's `betas`.